`environment.deleted` and `memory_store.deleted` fire in Claude Managed Agents whenever the corresponding resource is deleted, and that includes a resource that had been archived beforehand. A handler cannot follow the usual webhook pattern of fetching current state, because no object remains. It treats the event as final, exactly as it does for `agent.deleted` and `deployment.deleted`.